**Fields available to every hook in the TypeScript Agent SDK**

Whichever event triggers it, a TypeScript Agent SDK hook can count on reading `session_id`, `transcript_path` and `cwd` as strings. Other shared fields may be missing and need a check: the strings `prompt_id`, `permission_mode`, `model`, `agent_id` and `agent_type`, the object `effort` (with a `level` string) and the object `context_window` (with a numeric `context_window_size`). This common set is defined by `BaseHookInput`, which every hook input type extends.

```typescript
function describe(input: BaseHookInput) {
  console.log(input.session_id, input.transcript_path, input.cwd);
  console.log(input.effort?.level, input.context_window?.context_window_size);
}
```